**Porting a Claude request from JSON to Ruby. What do I call the thinking display option?**

It depends on how you build the `thinking` value in the Ruby SDK. A plain hash keeps the name from the JSON and takes `display:`.

```ruby
thinking = {type: "adaptive", display: "omitted"}
```

The typed Ruby class uses a different spelling for the same option, with a trailing underscore: `display_`. Match the spelling to the form that you're using.

In both forms the option sets which text Claude's thinking blocks hold, and the usual rule applies: combining it with thinking type `"disabled"` or `"between_tools"` returns a 400 error.